`revoked_connection_ids` is the list that the Claude API unlink endpoint (`POST /v1/user_profiles/{id}/unlink`) returns in Linked billing, part of the Claude Platform OAuth beta. It's empty if the profile had no active connection. There is a second way to get an empty list: repeat the unlink more than a day after it failed with a `503`, and a `200` with nothing listed can come back. Such a late repeat leaves untouched what remains of the connections that the failed request ended, and those can retain OAuth tokens or billing access.